Kwame looks after a birdwatching station where a small Linux computer has two cameras attached, one of them mounted on its side. He wants software that lists the cameras, turns the picture and switches video on and off for viewers in a call.

The Zoom Video SDK for Linux puts these operations on its video helper, an `IZoomVideoSDKVideoHelper` obtained from `getVideoHelper()` on the SDK object. The Zoom plugin's Linux guide in anthropics/knowledge-work-plugins shows:

```cpp
IZoomVideoSDKVideoHelper* video = video_sdk_obj->getVideoHelper();
video->startVideo();
video->stopVideo();
video->rotateMyVideo(90);
IVideoSDKVector<IZoomVideoSDKCameraDevice*>* cameras = video->getCameraList();
```

`startVideo()` and `stopVideo()` turn video on and off, and `rotateMyVideo(90)` is the guide's rotation example. `getCameraList()` returns an `IVideoSDKVector<IZoomVideoSDKCameraDevice*>*`, a pointer to the SDK's list type holding camera device pointers, which gives Kwame his list of cameras.